**I left out `ttl`. How long does my entry live?**

*Sending only `{"type": "ephemeral"}` at the top level. My job calls Claude every 20 minutes with the same prefix.*

Five minutes. That is the default TTL (time to live) for automatic prompt caching, so a 20-minute gap outlasts it. To get a 1-hour TTL, add the `ttl` key to the top-level field:

```json
{ "cache_control": { "type": "ephemeral", "ttl": "1h" } }
```

The longer lifetime costs more. Writes with a 1-hour TTL are billed at 2 times the base input token price, against 1.25 times for 5-minute writes. On Claude Sonnet 5.6 that is $4 versus $2.50 per million tokens. The top-level field works on every platform except Amazon Bedrock (`bedrock-runtime`).